`Anthropic.Helpers` is the namespace in the Anthropic C# SDK (GitHub repository anthropics/anthropic-sdk-csharp) that holds the curated helper surface users import. It has public sub-namespaces as well, such as `Anthropic.Helpers.Beta`, which contains the tool runner. The repository's CLAUDE.md, a guide for human and AI contributors, says that new internal plumbing shouldn't be added directly to `Anthropic.Helpers`, since that namespace is the curated surface meant for users.